**Q: NVIDIA FLARE plugin for Claude: which skills come with it?**

The Claude marketplace listing for the NVIDIA FLARE plugin shows six skills under "What's included":

- `nvflare-autofl`
- `nvflare-autofl-report`
- `nvflare-convert-huggingface`
- `nvflare-convert-lightning`
- `nvflare-convert-pytorch`
- `nvflare-diagnose-job`

Two of them concern Auto-FL: `nvflare-autofl` optimizes an existing NVIDIA FLARE (NVFLARE) job, and `nvflare-autofl-report` produces the final report for a stopped or interrupted campaign. The three `nvflare-convert-` skills turn existing training code into an NVFLARE federated job, one each for Hugging Face, PyTorch Lightning and plain PyTorch. The remaining skill, `nvflare-diagnose-job`, is for finding out why a reported job failure signal occurred.